A marina management company is vetting a small folder that helps Claude answer boaters' questions. It contains one markdown file and no scripts, yet a line tells Claude to call `TideData:get_forecast`. The reviewer doesn't recognize the notation and is inclined to mark the folder low risk.

Text shaped like `ServerName:tool_name` in an Agent Skill's instructions is a reference to a tool on an MCP server, here a server named `TideData` and its tool `get_forecast`. The enterprise risk tier assessment rates MCP server references as High concern, because they extend access beyond the Skill itself.

The reviewer should record the High rating before any approval to deploy. The tool also belongs on the list that the review checklist requires, which covers all bash commands, file operations and tool references that the Skill instructs Claude to run.